Masjidbox, a plugin in the Claude marketplace, serves developers as well as people who are looking up a masjid (mosque). Its listing addresses them directly: "Building on the Masjidbox API? Search its docs from your editor." A developer working with that API can therefore use the plugin to search the API's documentation from inside the editor.